`resource.id` is the ID of the object that `client.beta.sessions.resources.add` returns in Ruby when a file is attached to an open Claude Managed Agents session (beta). It looks like `"sesrsc_01ABC..."` and is separate from the uploaded file's ID. Keep it, because `client.beta.sessions.resources.delete` takes this value as its first argument, together with `session_id: session.id`.

```ruby
resource = client.beta.sessions.resources.add(
  session.id,
  type: "file",
  file_id: file.id
)
puts resource.id # "sesrsc_01ABC..."

client.beta.sessions.resources.delete(resource.id, session_id: session.id)
```